A contracts administrator is onboarding a new vendor that has sent no data terms of its own. He asks whether the review tool can write the agreement from a blank page.

The dpa-review skill in the privacy-legal plugin of Anthropic's claude-for-legal repository does not draft a Data Processing Agreement (DPA) from scratch. Its job is to review a DPA against the team's playbook and produce a memo with redlines.

If the answer is "use our template," the skill tells Claude to pull the template from the seed docs path in the config CLAUDE.md:

```
~/.claude/plugins/config/claude-for-legal/privacy-legal/CLAUDE.md
```

Seed documents are the three files that the plugin reads at first run: the team's privacy policy, its DPA template and one PIA the team is happy with.